**When session execution must stay on your own infrastructure**

Some teams have network, tooling, or compliance requirements that call for Claude Code cloud sessions to execute on infrastructure the organization controls. The feature built for them is the self-hosted environment, a public beta for Team and Enterprise organizations that is off by default. It comes with operational work: the team builds the runner image and keeps it maintained, runs the fleet of runners that execute sessions, and controls the fleet's network. Most teams do better with Anthropic-hosted environments, because those leave nothing to operate or maintain.